The Agent SDK `setModel()` method switches a session's model, and Claude Code checks the value at the switch. With Claude Code v2.1.268 or later, it confirms the model ID with your provider the first time the session switches to it, on every provider, unless it accepts the ID locally, as it does for your custom model option. An ID your provider doesn't offer is refused at the switch. Apps such as the Desktop app get the same check. For a switch from a Remote Control device on the Anthropic API, Claude Code checks the value locally and sends no request.